**Q: There's a Beta badge on our MCP tunnel's page in claude.ai. Do the Claude Enterprise setup repair steps work for us like for anyone else?**

A: That depends on your release. A **Beta** badge marks a research preview tunnel. Two other signs mean the same thing: the page shows **Beta token**, or it has no **Connect tokens** section. Any one of the three is enough.

For a research preview tunnel, the setup repair instructions (such as running setup again or rebuilding a lost Docker Compose `data/` directory) apply only on release 3.0.0 or later. If you're on 3.0.0 or newer, go ahead. On an earlier release, follow the procedure for upgrading from research preview, or contact your Anthropic account team.